**Five tools, and only one needs live arguments**

*Our agent on the Claude API has four lookup tools and one that takes a long document body. Can that one stream its parameter values in finer pieces while the rest stay as they are?*

Yes. The feature is fine-grained streaming for tool parameter values, and it is enabled on individual tools through `eager_input_streaming`. Turn it on for the document tool and leave it off the four lookup tools.

The default explains why it matters for long values. Normally the API buffers each key and value in a tool's `input` until it is complete, then emits them as chunked partial JSON, so delays between events can occur while the model generates a value. Any further tool that should use fine-grained streaming needs its own `eager_input_streaming` setting.